**Earlier thinking blocks in context**

Earlier thinking blocks are the blocks of thinking content from previous Claude API responses in a conversation. Claude Platform has no single rule for which of them are kept in context, because the answer depends on the Claude model in use. An application that runs multi-turn conversations with thinking should rely on the behavior of the specific model it calls.